**Which stream event means a thread turn is ready to continue?**

*First streaming project here. With Claude API message threads, I see several event types go by. At what point do I have what I need for the follow-up request?*

Two events matter. Message threads (beta, header `message-threads-2026-08-12`) keep the conversation on the server, and each follow-up is a continue request that names the previous response `id`. That `id` arrives in `message_start`, so store it then. Send the follow-up only after `message_stop`:

```json
"thread": {"type": "continue", "previous_message_id": "<id from message_start>"}
```

A continue request sent before `message_stop` can return a 404 error. A previous response that is still generating is one of the causes of the error code `thread_not_found`.